**File verdict timeout (ms)** is the Inference hooks setting that limits how long a file check may take. Inference hooks, offered only to Claude Enterprise organizations, send a file frame to your AI security server, which answers allow or deny. This setting accepts 1 to 10,000ms and defaults to 10,000ms, separately from the timeout used for prompt and tool call frames. Time spent sending the frame counts against it, which means a large frame crossing a slow link can run out of time.